`Nothing started. Claude Code's built-in /ship doesn't start in this kind of session` means that the command was typed somewhere it can't begin, `claude -p` being one example. A matching message exists for `/steward`. The place that works is a session opened by running `claude` in a terminal, where you can type `/ship` to open a pull request or `/steward` to have Claude follow up on one that is already open.